**Q: A customer is granting reviewers access to folders in their Cloud Storage bucket. Which path prefix should the grants use?**

Use `<organization ID>/<user profile ID>/`. In a customer-held Google Cloud Storage bucket for Enterprise Frontier Safeguards (EFS) on Claude Platform, the folders sit under that longer prefix, not under the `<organization ID>/` prefix that other EFS pages show. It covers the access that the customer grants reviewers, the `safeguards-data/slab/` folder, and `review-responses/`, where Anthropic reads the customer's responses to Safety Cases. Responses, for instance, go under `<organization ID>/<user profile ID>/review-responses/`. Mention the prefix when you send the customer their Terraform file and commands.